**Self-test: MCP tunnel basics on Claude Platform**

Try each question before reading its answer.

**1. What must run inside your network to attach it to an MCP tunnel?**
A tunnel stack, which is two containers. One is the proxy, Anthropic's routing component. The other is cloudflared, the open-source tunnel connector from Cloudflare.

**2. Is the feature open to every Claude Platform user?**
No. MCP tunnels on Claude Platform are a research preview, and you have to request access. Claude Enterprise customers have separate MCP tunnels documentation.

**3. Where does each TLS layer end?**
Outer mTLS takes the MCP request from Anthropic's back end to the tunnel edge, the Cloudflare servers that cloudflared dials. Inner TLS is a second handshake carried in the tunnel's plaintext WebSocket stream. It begins at Anthropic's back end and ends at your proxy.

**4. A colleague finds `/etc/mcp-gateway/config.yaml` and asks where the gateway container is. What do you say?**
There is no extra container. `mcp-gateway` is another name for the proxy, seen in that container-internal path and echoed in the Helm `gateway.config.*` values. The image, the Compose service and the Helm container are called `mcp-proxy`.

**5. Which credential mode does this Helm value select?**

```yaml
setup:
  enabled: false
```

External mode, in which you provision credentials by hand. It is also called the manual flow, and its tab in the deploy guides reads "Without programmatic access".

**6. And if `setup.enabled` is left unset?**
The default is `true`, which is Managed mode. That is the programmatic flow, found under the tab "With programmatic access".